Two teams at a used-textbook exchange share one Anthropic organization, and both are planning heavy back-to-campus jobs on Claude Opus 5.6. The developer coordinating them wants the organization's ceilings for that model alongside the ceilings of one team's workspace.

The Admin API offers two rate limit reports, one for each view. In the Python SDK:

```python
client.beta.organization.rate_limits.list(model="claude-opus-5-6")
client.beta.organization.workspaces.rate_limits.list("wrkspc_...")
```

The first call is narrowed here with `model="claude-opus-5-6"`. The second takes a workspace ID, which begins with `wrkspc_`, and reports on that workspace. The filters `model` and `group_type` are optional and can be left out. Both lists support pagination, so the script should page through them like any other list endpoint instead of assuming that one response holds everything.